# Decision guide: archive or delete in Claude Managed Agents

Agents, environments, sessions, vaults and credentials all follow one lifecycle pattern: list, retrieve, update and archive. Delete exists as well, but only for some resource types. Two verbs can therefore retire a resource, and they leave different things behind.

| Question | archive | delete |
|---|---|---|
| Is the record kept? | Yes, for audit and retrieval | No, it is removed entirely |
| When does it fit? | Most workflows | When the record itself must be gone, such as test cleanup |
| Is it offered on all five resources? | Yes | Only on some |

**You want quota back.** Archive is enough. It tears down any live container and stops the resource from counting against workspace quotas.

**You may need to know later who an agent acted for.** Prefer archive. A vault is a per-user container of credentials. When a session is created with `vault_ids`, all of the agent's activity against an MCP service such as GitHub runs through that vault's credential, and the vault's `metadata` links it to one end user. An archived record remains retrievable, while a deleted one does not.

**You are clearing out test fixtures.** Delete is suitable, where the resource supports it.

Inspect before retiring anything. With the Python SDK's `client.beta` namespace, where `client` is an `Anthropic()` instance and `agent` was created earlier:

```python
listed = client.beta.agents.list(limit=5)
print(f"workspace has at least {len(listed.data)} agents")

retrieved = client.beta.agents.retrieve(agent.id)
print(retrieved.name, retrieved.version)

client.beta.agents.archive(agent.id)
```

List results arrive in `.data`. Vaults carry one caveat: archiving a vault does not archive its credentials, so archive those first.